Network secrets for Claude Code cloud sessions changed in version 2.1.316, released on October 31, 2026. Enterprise members had been able only to view them. After the change, Enterprise members could add network secrets and delete them, and this applied to their own cloud environments.